**Flagging a truncated streamed reply in Python**

To warn a user that a streamed reply from `claude-opus-5-6` ran out of room, a program using the Anthropic Python SDK has to capture why generation ended. It loops over the stream's events, ignores all but the `message_delta` type, and keeps the reason only when one is set. The attribute holding it is `event.delta.stop_reason`.

```python
client = anthropic.Anthropic()
reason = None

with client.messages.stream(
    model="claude-opus-5-6",
    max_tokens=1024,
    messages=[{"role": "user", "content": "Explain how tides work."}],
) as stream:
    for event in stream:
        if event.type == "message_delta" and event.delta.stop_reason:
            reason = event.delta.stop_reason

if reason == "max_tokens":
    print("Response was truncated")
```